# How to get typed fields from Claude in an email agent listener

This guide follows the Meeting Request Extractor, a TypeScript example listener in the Claude Agent SDK email agent demo. A listener's handler receives an `email` and a `context`, and `context.callAgent` returns structured output from Claude.

**1. Declare an interface for the result.**

```typescript
interface MeetingDetails {
  isMeetingRequest: boolean;
  title?: string;
  date?: string;
  time?: string;
  duration?: string;
  location?: string;
  attendees?: string[];
  agenda?: string;
}
```

**2. Pass a JSON Schema that mirrors it.** Supply the interface as the type parameter, along with `prompt`, `schema` and `model`. Here `prompt` is a string that holds the subject, the body and the list of items to extract.

```typescript
const details = await context.callAgent<MeetingDetails>({
  prompt,
  schema: {
    type: "object",
    properties: {
      isMeetingRequest: { type: "boolean" },
      title: { type: "string" },
      date: { type: "string" },
      time: { type: "string" },
      duration: { type: "string" },
      location: { type: "string" },
      attendees: {
        type: "array",
        items: { type: "string" }
      },
      agenda: { type: "string" }
    },
    required: ["isMeetingRequest"]
  },
  model: "sonnet" // Better understanding for extraction
});
```

The example selects `"sonnet"`, and its comment gives the reason as better understanding for extraction.

**3. Expect gaps.** The `required` list names `isMeetingRequest` alone. The six string fields and the `attendees` array may be absent, which is why the interface marks them with `?`.

**4. Format around missing values.**

```typescript
const meetingInfo = [
  `📅 Meeting: ${details.title || "Untitled"}`,
  details.date && `Date: ${details.date}`,
  details.time && `Time: ${details.time}`,
  details.location && `Location: ${details.location}`
]
  .filter(Boolean)
  .join("\n");
```

A missing title becomes "Untitled". When the date, time or location is absent, its entry is falsy, `.filter(Boolean)` removes it, and the text has no line for it.